The data engineers on Priya's team already work in a terminal all day and each have a Google account. She wants them chatting with Claude on the desktop without handing out a shared secret file. Her company subscribes to Claude Models on Google Cloud (Anthropic managed), the Claude API operated by Anthropic and billed through Google Cloud.

The gcloud sign-in method for Claude Desktop on 3P (version 19.9903.0 or later) suits users who have the gcloud CLI and their own Google accounts. Priya installs the gcloud CLI on each device. Every engineer then runs this command and signs in when the browser opens:

```bash
gcloud auth application-default login
```

Running it saves that person's Application Default Credentials on the device, which Claude Desktop uses when it's configured with no credentials file path. Once the sign-in expires, the engineer repeats the same command.